**Did Anthropic fold Claude Design into the main Claude app at some point? When did that happen?**

Yes. On December 14, 2026, Anthropic published a Claude changelog entry titled "Claude Design is now built into Claude." The change means a person can take an idea through to a design without leaving the Claude conversation where the idea came up. Anthropic put it this way: "You can now go from an idea to a design in the same Claude conversation." Before that date, Claude Design had its own site at claude.ai/design, and Anthropic closed that site on the same day, December 14, 2026.